**Q: So if `/pre-meeting` just analyses a portfolio I already saved, there's no save prompt?**

Correct. In the `/pre-meeting` skill of Anthropic's Claude for Financial Advisors plugin, a run that saves nothing asks nothing about saving. The request exists to get the advisor's agreement before a new portfolio is written to the portfolio analytics platform (for example BlackRock Advisor Center). The skill names four runs where it doesn't come up: one that analyses a portfolio already saved, one where the platform isn't connected, one with no holdings to build a portfolio from, and one where the platform's security search, which resolves each position, failed.